The portfolio-rebalance-review skill in Anthropic's Claude for Financial Advisors plugin asks the advisor's permission before saving holdings to the portfolio analytics platform, but only when a save will actually happen. Its rule is that a run that saves nothing asks nothing. Four runs fit that description: one that analyses a portfolio already saved, one where the analytics platform isn't connected, one with no holdings to build a portfolio from, and one whose security search on the platform failed.